To show whoever is speaking at the moment, a Custom UI app on the Zoom Meeting SDK for Windows asks its video container for an element of type `VideoRenderElement_ACTIVE`. The app gives the element a rectangle with `SetPos`, makes it visible with `Show()`, and calls `Start()`, the call that begins automatic tracking of the speaker. In the partner-built Zoom plugin's example (Anthropic's knowledge-work-plugins repository), these calls are made after casting the pointer to `IActiveVideoRenderElement*`:

```cpp
err = pVideoContainer->CreateVideoElement(&pElement, VideoRenderElement_ACTIVE);
IActiveVideoRenderElement* pActive = dynamic_cast<IActiveVideoRenderElement*>(pElement);
pActive->SetPos(activeRect);
pActive->Show();
pActive->Start();
```